**`message.role === "system"` as the narrowing check**

`message.role === "system"` separates the system type from the other two members of the `MessageParam` union in the Anthropic TypeScript SDK v1. Code handling a message of any role must check `role` before it replaces or adds content blocks, and before it reads the beta fields `clear_at` or `output_config`.

```typescript
// Before
const copy: Anthropic.MessageParam = { ...message, content: blocks };

// After
const copy: Anthropic.MessageParam =
  message.role === "system" ? message : { ...message, content: blocks };
```